# How to Run `/semester-handoff` for a Clinic

These steps cover the `/semester-handoff` skill in the legal-clinic plugin from Anthropic's anthropics/claude-for-legal repository. The skill writes case handoff memos when a law school clinic's students change over.

**1. Choose the scope.** Both arguments are optional. The skill's argument hint reads:

```
[--semester=YYYY-term (default: current)] [--case=[case_id] (for a single case)]
```

Leave out `--semester` to use the current semester. Add `--case` to limit the run to one case.

**2. Check the inputs.** The skill reads from `~/.claude/plugins/config/claude-for-legal/legal-clinic/`:

- `CLAUDE.md` supplies the clinic profile, semester dates, practice areas and supervision style.
- `deadlines.yaml` supplies active deadlines grouped by case.
- `client-comms/[case-id]/log.md` supplies each case's communications history.

It also draws on the clinic's case files, intake summaries and student roster.

**3. Have a case list ready if needed.** Active cases are gathered from intake records, the case_ids in `deadlines.yaml` and the client-comms folders. Where the clinic keeps no central active-case list, the skill instructs Claude to ask for one rather than guess.

**4. Confirm ownership.** Each outgoing student owner is mapped to an incoming owner. An unknown incoming owner is recorded as "TBD — professor to assign".

**5. Collect the output.** The files land here:

```
~/.claude/plugins/config/claude-for-legal/legal-clinic/handoffs/[semester]/[case_id].md
~/.claude/plugins/config/claude-for-legal/legal-clinic/handoffs/[semester]/_summary.md
```

The first path holds one memo per case, and the second holds the cohort summary.

**6. Expect routing.** The documents then follow the clinic's supervision model, which is a formal queue, configurable flags or lighter-touch.